FTC v. Humor Rainbow/OkCupid is a March 2026 case listed in the Product Legal Currency Watch, the file in Anthropic's claude-for-legal product-legal plugin that flags areas of law likely to have changed since model training. Placed under the heading "FTC §5 and dark patterns", it is summarized there as treating undisclosed training-data sharing as a §5 violation. The file was last verified on 2026-05-10.